Zero data retention (ZDR) eligibility extends to fast mode, the Claude Platform option that a Messages API request selects with `speed: "fast"`. Fast mode has no endpoint of its own: requests go to the same Messages API endpoint and are served with faster inference. ZDR therefore applies whichever speed setting the request carries. One caveat remains, which is that restrictions apply to Covered Models.